**What does an agent load from an Agent Skill at startup?**

*What's the standing cost of a skill that never gets used in a session?*

About 100 tokens of metadata. Agent Skills are loaded progressively, with more detail pulled in only when a task needs it, and the first level of that scheme is metadata. At startup the agent loads two fields from the YAML frontmatter of `SKILL.md`, `name` and `description`, and it does so for all skills:

```markdown
---
name: skill-name
description: A description of what this skill does and when to use it.
---
```

Nothing else from the skill is part of that first level. The Markdown body below the frontmatter waits until the skill is activated, and bundled files wait until they are required.